The Zoom plugin for Claude, kept in Anthropic's knowledge-work-plugins repository, includes the reference "Web: Performance and CPU (Meeting SDK)", which ends its practical checks with advice for constrained machines. For Zoom Meeting SDK web integrations running on such hardware, it recommends two measures: reduce unnecessary UI overlays and avoid heavy background effects.